**Zoom's `meeting.*` lifecycle webhook events**

`meeting.created`, `meeting.updated`, `meeting.deleted`, `meeting.started` and `meeting.ended` are among the key Zoom webhook events listed in the meeting-lifecycle example of the partner-built Zoom plugin (anthropics/knowledge-work-plugins). `meeting.created` fires when a meeting is created, and `meeting.updated` fires when its details change. `meeting.deleted` marks a deletion. `meeting.started` arrives when the meeting begins, and `meeting.ended` arrives when it ends.